Suppose traffic to your self-hosted Claude Managed Agents server crosses two proxies, and the console has no risk detection. Review both of them, because the requirement covers every proxy and not only the first. Each needs to let one path through and keep the caller's `Authorization` header on the request. That path is `/cma-server/console/features`.